Seeing `unsupported_charset` from the Claude Enterprise Plugins API means that the request's `Content-Type` header needs a change. The code is returned with status `400` on an upload or on `validate_archive` when that header names a charset other than UTF-8, ISO-8859-1, or US-ASCII. Send the request again with one of those three charsets, or with no charset at all.